For a farm-share subscription service, every customer message becomes an `Order`, defined as a Pydantic model. The developer currently exports the model's schema, wraps it in nested dictionaries and sends that with each request, wondering whether all the wrapping is necessary.

With version 1.x of the `anthropic` Python SDK there are two routes on the beta Messages API. One builds the schema dict by hand for `create()`; the other gives the class directly to `parse()`, and that is usually the better choice when a Pydantic model defines the output.

```python
# by hand
client.beta.messages.create(..., output_config={"format": {"type": "json_schema", "schema": Order.model_json_schema()}})

# usually better
client.beta.messages.parse(..., output_format=Order)
```

The value matters: `output_format=` takes a type such as `Order` on the `parse()` helper. A raw schema dict belongs in `output_config={"format": {...}}` in 1.x.